**Faking an MCP tool's answer in a Claude Code plugin eval**

To give Claude a prepared response in place of a real MCP tool's result while `claude plugin eval` tests a plugin, write the response as the body of a Markdown file. That body can echo an input value through `{{input.<field>}}` or pull in a fixture through `{{file:fixtures/<name>}}`. When one case needs a different answer, it supplies a replacement in a `mocks/` directory of its own, overriding only the files it redefines. These mock files, supported in Claude Code v2.1.269 or later, are named `<tool>.md`, one per tool, and live under `mocks/<server>/`.

```markdown
Created ticket titled {{input.title}}
```